# Self-test: four predictions about the Anthropic Terraform provider

Predict each result, then check the answer. All cases use the Claude API.

**1. A federation profile without `org:admin` runs `terraform plan` on a configuration that already manages an `anthropic_federation_issuer`. Does Terraform propose to create it again?**

No. The API says "not found" for federation resources, service accounts and workspace service accounts when a federation profile or login is missing `org:admin`. Terraform can't distinguish that from a real absence, so the plan stops with an error such as "Cannot tell whether the resource exists" and the issuer stays in state. Apply and destroy stop the same way. A login with `org:admin` whose owner has lost the organization admin role triggers it too, whereas an API key is clearly refused.

**2. What gets that plan running?**

A credential with `org:admin` in the provider block that manages the issuer, backed by a user or service account with the admin organization role. After that, repeat the command.

**3. An `anthropic_skill` has six versions, and `terraform destroy` removes the resource. How many versions remain?**

None. Destroying the resource deletes the skill and each version it has.

**4. One argument of a `beta_` resource type needs a beta header of its own. Does the provider add it?**

Not automatically. Types such as `anthropic_beta_vault` call beta APIs, and the provider sends whichever beta header every call to that API needs. A further header, like one tied to a single argument, has to be listed in the type's `betas` argument, provided the type has that argument.